A developer on a recipe app writes a Java helper that builds one request to Claude and then tries to change a field before each call. The IDE offers no `setMaxTokens` or any other setter, and she suspects a missing dependency.

Nothing is missing. In the Anthropic Java SDK, request and response objects are immutable and have no setters. Most of their classes instead come with a builder, which assembles a new object, and a `toBuilder()` method, which turns an existing instance back into a builder so that a modified copy can be made:

```java
MessageCreateParams params = MessageCreateParams.builder()
    .maxTokens(1024L)
    .addUserMessage("Suggest a dinner with lentils")
    .model(Model.CLAUDE_OPUS_5_6)
    .build();

MessageCreateParams longer = params.toBuilder()
    .maxTokens(2048L)
    .build();
```

Her helper should return the new object from `build()`. The pattern covers most classes, but unions and enum-like classes such as `Model` have neither a builder nor `toBuilder()`.